`pyright` and `mypy` are Python type checkers, and both are useful when upgrading the `anthropic` Python SDK from 0.x to 1.x. Almost every edit the upgrade requires is mechanical. Once 1.x is installed, a type checker flags nearly all of those edits, so its output works as a cross-check against the developer's own list of call sites to change. The coverage is nearly complete, not total.